# Troubleshooting: a client feature is missing in the Anthropic C# SDK

**Symptom.** Code written for the Anthropic C# SDK refers to a property or capability that your installed version does not have.

**Likely cause.** The package predates the release that introduced it. Compare your version with the entries below and upgrade.

*API error exceptions have no `ErrorType`.* That property was added in 12.10.0 (2026-03-31).

*Message responses carry no structured `stop_details`.* Version 12.11.0 (2026-04-01) added it, and the same release enabled gzip decompression in the client.

*You cannot reach the raw HTTP response.* Raw response access arrived in 12.2.0 (2026-01-14), which also supported `WithRawResponse` in the Foundry client, added helper functions for raw messages and added strong naming to the client.

*`HttpResponse` lacks common response headers.* They were added in 12.4.0 (2026-02-05).

*`EnvironmentUrl` is not found, or multipart form data is unsupported.* Both came in 12.1.0 (2026-01-06).

*Uploads or streaming aggregators are unavailable.* Version 12.5.0 (2026-02-12) enabled the upload endpoint and added streaming aggregators. Multipart support from 12.1.0 came before the upload endpoint was enabled, so check for 12.5.0 when the upload endpoint is what you need.

*Handlers are not supported as a first class feature.* First class handler support was added in 12.25.0 (2026-06-05).

*Headers set via env are ignored, or an authentication method is absent.* Version 12.18.0 (2026-05-05) introduced setting headers via env, Workload Identity Federation, interactive OAuth and auth profiles. Targeting a workspace during OIDC (OpenID Connect) federation token exchange was added separately in 12.19.0, also dated 2026-05-05, so 12.18.0 has federation without that option.